**Where to go next after using ClinicalTrials.gov data for protocol work in Claude**

A user who has benchmarked endpoints or reviewed eligibility criteria with Claude's ClinicalTrials.gov connector may want further reading on protocol work with Claude. The Claude Academy tutorial that teaches the connector closes with a "learn more" reference for this. It leads to the guide "How to use the Clinical Trial Protocol skill with Claude", which covers Claude's Clinical Trial Protocol skill.